**Declining the move to chart 3 after a chart mismatch**

Not ready to move an MCP tunnel install in Claude Enterprise to Helm chart 3? After the setup error `this release runs chart 2.x, and this is chart 3.x`, staying on chart 2 takes two things. Your values must not include `tunnel.connectTokenSecret`. Your Helm command must use the chart 2 address, even when the install has a custom name, and that address is the one with `mcp-tunnel`.